Are the Model Context Protocol's existing primitives enough to carry agent skills, and which conventions ought to become standard? These were open questions in the discussion from which the Skills Over MCP Working Group emerged. The proposal that raised them was "Agent Skills as a First-Class MCP Primitive", numbered SEP-2076.